**Tracing a chat answer back to its origin**

A person using Claude as an alternative to search can ask where a given reply came from. It may have come from what the model learned in training, from something the person typed or shared in the conversation, or from a lookup that Claude ran itself. All three happen. They sort into two categories: the training knowledge is called parametric memory, and the rest is called context. Claude has no third place from which to know things about the world.